Knowing how many test tickets Claude labeled correctly, and how many tokens the calls consumed, does not reveal whether a router is ready. The numbers allow accuracy and cost per classification to be calculated, but nothing in them says which accuracy is high enough or which cost is low enough. Someone has to set those lines clearly. A proper ticket-routing evaluation therefore pairs its measurement script with defined thresholds and benchmarks.